A team building a document summarizer on Claude should expect to combine several methods, both in the system that writes the summaries and in the framework that evaluates them. ROUGE scores, a traditional automated metric, are useful but limited in capturing coherence, factual accuracy and relevance, so other checks go alongside them. The judgment that this work is an art, one that succeeds only through a blend of methods, closes the August 2024 Claude Cookbook guide "Summarization with Claude".